AutoRFP.ai is described in its Claude marketplace listing as AI RFP software with source-grounded answers, where RFP stands for request for proposal. Its connector brings two things into Claude. The first is a user's live projects, which cover RFPs, due diligence questionnaires (DDQs) and security questionnaires. The second is the user's AI library. An AutoRFP.ai account is required to use the connector.